Nothing has ever been reviewed on the new self-hosted Managed Agents server at a moving company, where agents draft relocation estimates. The console page for session reviews reads "Last check couldn't start".

This message comes from risk detection, whose checks review agent sessions and flag high-risk ones. It means that the server's setup stopped the check. One example of such a setup is `inference.provider` set to `gateway`. The server log gives the actual reason, so read it before restarting anything. On Kubernetes:

```bash
kubectl -n cma-server logs -l anthropic.com/role=server --tail=-1 --prefix
```

The wording depends on history. Had an earlier check completed on this server, the page would show **Failed** instead of "Last check couldn't start".